**Q: I thought Claude Opus 4 and Claude Opus 4.1 were flagged as deprecated together in the Ruby SDK. Am I remembering that right?**

They were flagged separately, almost two months apart. The Anthropic Ruby SDK marked Claude Sonnet 4 and Claude Opus 4 as deprecated in version 1.34.0, released on 2026-04-14. Claude Opus 4.1 was not part of that change. It was marked as deprecated in version 1.45.0, released on 2026-06-05.

The model that was paired with Claude Opus 4 was Claude Sonnet 4. From version 1.45.0, all three models had been marked as deprecated in the Ruby SDK, and releases before 1.34.0 predate both changes.